# Update or Create: two Admin API routes to an attached bucket, compared

The Admin API offers two ways to give a workspace customer-owned storage, the Enterprise Frontier Safeguards (EFS, beta) feature that puts Sealed Safety Data in a bucket you own. One updates an existing workspace. The other sends identical settings in a Create Workspace request.

| | Update (attach) | Create Workspace |
| --- | --- | --- |
| Settings | `inference_data_privacy` | The same settings |
| Legacy Zero Data Retention (ZDR) | The workspace moves to EFS, unless the request fails with a `message` saying it can't move to your own storage | The new workspace uses EFS, even in a Legacy ZDR organization |
| Timing | Not immediate | Not immediate |

SDK spelling varies: Java and PHP use `inferenceDataPrivacy`, and C# and Go use `InferenceDataPrivacy`.

Some error codes mean the same thing on both routes. With `baa_confirmation_required`, the organization has a Business Associate Agreement (BAA), and the fix happens in the Claude Console by turning on EFS and selecting the checkbox about protected health information. With `transcripts_storage_required`, the request has to include `inference_data_privacy.transcripts_storage` too. That field, called **Safety Case and Transcript storage** in the Console, directs Transcripts and Safety Cases to a bucket that can receive them, using type `external` and the ID given in `safeguards_storage`. On the Create route, neither code leaves a workspace behind.

Creating adds a question: does the workspace exist after the error? After `authorization_check_unavailable` it doesn't, so wait the number of seconds in the `Retry-After` header and send the request again. After `workspace_created_incomplete` it does, and the request must not be sent a second time.